`allowed_hosts`, the host list that a Claude Managed Agents environment uses under `limited` networking, serves the session's sandbox and the web tools together. Adding a host so that `web_search` can return its results, or so that `web_fetch` can read its pages, has a second effect: the sandbox gains access to that host too. An entry made with only the web tools in mind is therefore not exclusive to them.